**My SSH session in Claude Desktop keeps failing and I'm out of ideas. I figure I send the logs to someone and they'll see which server it was. Who gets them?**

Send the zip file of Desktop's logs to whoever manages the remote machine, but don't count on the logs to identify it. They may not name the host, so say which host failed and when it happened. To create the zip, open **Help > Troubleshooting** and select the show-logs item for your system, and Desktop saves the file in your Downloads folder. Review its contents before sending, because the files can include names and other details from your environment.